A repository with a Go backend and a TypeScript frontend uses more than one language, so Claude asks which applies before giving Claude API guidance. In a single-language project, files like `go.mod`, `tsconfig.json` or Python's `requirements.txt` identify the language and the matching documentation loads. Code in C++, Rust or Swift falls outside the supported languages and gets cURL/raw HTTP examples. The `claude-api` Agent Skill is responsible for this detection.